**I set my Managed Agents budget amount to `"25.00"` for $25 and it was rejected. What's the right format?**

The field isn't in dollars. In a Claude Managed Agents (beta) session budget, `max_list_cost.amount` is a whole number of US cents, so `"500"` means $5, `"125"` means $1.25 and `"50"` means 50 cents. Decimal forms such as `"25.00"` are refused. For $25, write this in Python:

```python
budget={
    "type": "limit",
    "max_list_cost": {"amount": "2500", "currency": "USD"},
}
```

The value must be greater than zero and have no leading zeros. Keep the quotes too: the amount is a string instead of a number so that float rounding is never applied to it.